The tres-recon-gaps skill of the TRES Finance plugin for Claude Code fills the identifying arguments of `createPlug`, the one-time plug mutation, from the fields of the gap row. The asset key string serves as the asset ID, and the wallet address serves as the third-party identifier. For native assets such as ETH or AVAX, `assetIdentifier` is `"native"`.

| Argument | Value |
|---|---|
| `platform` | `asset.platform` |
| `belongsToId` | `belongsTo.id` |
| `assetId` | `asset.key` |
| `assetIdentifier` | `asset.identifier` or `"native"` |
| `thirdPartyIdentifier` | `belongsTo.identifier` |